**Migration review: moving a Claude workload from Amazon Bedrock to Claude Platform on AWS**

A team that already calls Claude through Amazon Bedrock has four billing items to check before it sends traffic to Claude Platform on AWS.

*Operator and prices.* Bedrock is partner-operated, so the cloud provider issues the invoice, and official prices are published at aws.amazon.com/bedrock/pricing/. Claude Platform on AWS is operated by Anthropic and billed through AWS Marketplace.

*Billing unit.* After the move, charges arrive in Claude Consumption Units (CCUs). Anthropic prices the tokens in USD at its standard per-model, per-feature rates, subtracts any negotiated discount, converts the remainder at $0.01 USD per CCU, and sends the quantity to AWS Marketplace every hour. One CCU line item appears on the AWS bill.

*Geographic routing.* The two platforms control geography differently. On Bedrock, beginning with Claude Sonnet 4.5, Claude Haiku 4.5 and Claude Opus 4.5, you pick an endpoint type. A global endpoint routes dynamically for maximum availability. A regional endpoint guarantees data routing through specific geographic regions and costs 10 percent more than global. On Claude Platform on AWS, the control is the `inference_geo` parameter. For Claude 4.6 and later models, `inference_geo: "us"` multiplies pricing by 1.1x, and the default `inference_geo: "global"` keeps standard pricing.

*Existing discounts.* A team that holds an Amazon Bedrock private offer should contact its Anthropic or AWS account representative before getting started, to make sure that its discounts are applied correctly on the new platform. The order matters: usage incurred before the private offer is accepted cannot be discounted retroactively.